Every month an accountant receives a bank statement that is locked with a password she already knows. Her Python script has to open it, and she does not want the whole run to crash when unlocking goes wrong.

Anthropic's PDF skill handles this case in skills/pdf/REFERENCE.md, in the anthropics/skills repository, using the Python library pypdf. The script opens the file with `PdfReader`, checks `reader.is_encrypted`, and calls `reader.decrypt` with the password only when that check is true:

```python
from pypdf import PdfReader

try:
    reader = PdfReader("encrypted.pdf")
    if reader.is_encrypted:
        reader.decrypt("password")
except Exception as e:
    print(f"Failed to decrypt: {e}")
```

Because the steps sit inside try/except, an exception prints "Failed to decrypt" followed by the error, and the script carries on. The accountant swaps in her statement's filename and its real password.